Noor just joined a team with a large codebase. She asks Claude Code to find everywhere invoices are calculated, and she wants to keep discussing her feature while that hunt goes on.

Claude Code handles this through subagents, helpers to which Claude delegates work. Claude can send a broad codebase search to the built-in Explore agent. It can also fork side tasks while fork mode is on, which is the default. The subagents Claude starts run in the background by default, so Noor's main conversation keeps moving.

Claude decides whether to delegate, and sometimes it does the work itself. If Noor wanted a subagent and didn't get one, she asks for it in her prompt:

```
use a subagent to find every place invoices are calculated
```